Context editing, a beta feature of the Claude API enabled with the `context-management-2025-06-27` header, clears selected content from a growing conversation, such as old tool results or earlier thinking blocks. The work happens on the server: the API applies the edits before Claude receives the prompt. Nothing changes in the history that the application stores. That copy stays complete and unmodified, and the developer does not have to keep it in sync with the trimmed version.